A Claude Code self-hosted environment (public beta, Team and Enterprise plans) runs cloud sessions on your organization's infrastructure through runner processes that you deploy. Its smallest working form is one runner on a single host running one test session. Setup moves between two surfaces. On claude.ai you create the environment, check its status and route a session to it. In a terminal on the host you handle everything the runner does. Work through production hardening, which covers security posture, egress control, git credentials and orchestration, before you connect real repositories or internal systems.